Reading the logs of a nightly job that runs Claude Code in print mode, a build engineer finds a new line on stderr:

```
[claude-code:unrecognized_model]
```

This diagnostic arrived in Claude Code 2.1.233. Print mode writes it when a request goes out for a model ID that Claude Code doesn't recognize. Mapping that ID with `modelOverrides` silences the line.

The same engineer maintains a folder of skills for his team and suspects that one file has a broken header. Version 2.1.233 helps there as well, because plugin validation now checks a bare `.claude/skills` directory:

```bash
claude plugin validate
```

It reports SKILL.md files whose frontmatter fails to parse.